The chatbot setup guide in the Zoom plugin (a partner-built Claude plugin in the anthropics/knowledge-work-plugins repository) lists three prerequisites. The developer must have completed the Environment Setup. The developer must also have obtained five values: the Bot JID, Client ID, Client Secret, Account ID and Secret Token. Finally, a `.env` file containing those credentials must have been created. The Bot JID is the bot's identifier, written like an address, and the Secret Token is used to check webhook signatures.